**Q: Our finance lead keeps asking who bought extra seats and how many of each kind. Is any of that in Anthropic's compliance activity data, or do I have to dig elsewhere?**

The Compliance API feed at `GET /v1/compliance/activities` has an activity type for it: `seat_tiers_purchased`. It records that seat tiers were purchased or upgraded on a subscription, so upgrades land under this type as well as new purchases. Each record includes an `actor`.

For quantities, read `item_allocations`. This map goes from item type to a number and represents the desired seat tier allocations. The field is optional and nullable, so some records may have it as `null` or omit it.

```
GET /v1/compliance/activities?activity_types[]=seat_tiers_purchased
```